A fine-grained PAT (GitHub Personal Access Token) passed as `authorization_token` on a Claude Managed Agents (beta) `github_repository` resource grants what its Contents permission grants. At `Contents: Read`, the repo can be cloned and nothing further. At `Contents: Read and write`, pushing changes and creating pull requests become possible. Generating a pull request additionally requires GitHub MCP server access, since the repository resource covers only filesystem and git access.